# Lecture notes: one loop, two kinds of validator

Agent Skills, the `SKILL.md`-based instructions that Claude follows for specific tasks, can make Claude check its work before moving on. The pattern is a feedback loop: run a validator, fix the errors, repeat. It greatly improves output quality, and it works whether or not the Skill includes code.

| | Content review (no code) | DOCX editing (with code) |
|---|---|---|
| Work being checked | A draft | Edits to `word/document.xml` |
| Validator | `STYLE_GUIDE.md` | `ooxml/scripts/validate.py` |
| How the check runs | Claude reads and compares | A script executes right after the edit |
| Gate | "Only proceed when all requirements are met" | "Only proceed when validation passes" |
| After the gate | Finalize and save | Rebuild, then test the output document |

In the code-free column, the checklist has three items: terminology is consistent, examples follow the standard format, and every required section is present. When something fails, Claude records each issue with a specific section reference, revises the content and goes through the checklist again.

The scripted column uses two commands:

```bash
python ooxml/scripts/validate.py unpacked_dir/
python ooxml/scripts/pack.py unpacked_dir/ output.docx
```

The first may run many times. On a failure, the Skill directs Claude to review the error message carefully, correct the XML and validate once more. The second command waits until the first one passes. Validating immediately after an edit is how this loop catches errors early.